The Authentication Pattern example for the Zoom Meeting SDK on Electron is a file in the partner-built Zoom plugin, which lives in Anthropic's knowledge-work-plugins GitHub repository. It divides authentication into two parts. A backend generates the Meeting SDK JWT (JSON Web Token), the token that the SDK accepts for authentication. The Electron app then takes that token and uses it to authenticate with the SDK.